Accounts in Scope and Holdings Snapshot are the two tables in the prospect summary template, part of the prospect-intake skill in Anthropic's Claude for Financial Advisors plugin. The first records, for each account, its type (a Traditional IRA is the template's example), its custodian or provider, and its statement date. The second pairs an account label with the tickers or fund names held in that account. Their column headers are:

```markdown
## 1. Accounts in Scope
| Account Type | Custodian/Provider | Statement Date |

## 2. Holdings Snapshot
| Account | Holdings |
```